`crate::time` is where the hand-written code of the Anthropic SDK for Rust gets time from, and it also works on wasm (WebAssembly). Waits come from a different place, the client's `AsyncSleep`. The `CLAUDE.md` of anthropic-sdk-rust also sets two rules for logging. A log event names one of the targets in `src/lib.md`, and a duration is a number in a field whose name ends in `_ms`.